# How to let an existing WIF rule mint tokens in another workspace

Suppose a deploy pipeline already authenticates to Claude Platform through Workload Identity Federation (WIF) in a staging workspace and now needs production too. You do not need a second federation rule. A federation rule, which binds an identity provider's issuer to a service account, can be enabled in several workspaces through the Admin API.

**Where the first workspace came from.** Every create request must carry one of two things: a `workspace_id`, which turns the rule on in that workspace at creation, or `applies_to_all_workspaces: true`. A rule created with `workspace_id` gains further workspaces later through a subresource.

**Steps**

1. Read the rule with `GET /v1/organizations/federation_rules/{rule_id}` and check its `oauth_scope`. Callers using an OAuth token may create or modify only rules scoped `workspace:developer` or `workspace:inference`. If the rule has another scope, for example `org:admin` or `workspace:manage_tunnels`, make the change in the Claude Console.
2. List the current workspaces with `GET /v1/organizations/federation_rules/{rule_id}/workspaces`. The response holds the whole set; this list is not paginated.
3. Add the production workspace with `POST` on that same path.
4. Confirm that the target service account is a member of the production workspace. Federated tokens can act only where the account has membership, and the only implicit membership is the organization's default workspace.

**Undoing it.** `DELETE /v1/organizations/federation_rules/{rule_id}/workspaces/{workspace_id}` removes one workspace from the rule.

Other changes to the rule itself go through `POST /v1/organizations/federation_rules/{rule_id}`, the update endpoint. All of these requests need an `org:admin` OAuth bearer token.